A cooking instructor is launching a weekend class series and needs a simple page online that explains it. She also expects to change the dates and descriptions several times before the first session. The Moda plugin for Claude can create websites and landing pages that the user can edit and publish. A landing page is a single web page built around one offer, which suits her class series. She connects Moda, adds her brand, and asks Claude to create the page. Because the result is editable, she can change any element directly or ask Claude to revise the whole design, and she publishes it when it reads the way she wants.